**Which Claude Code release brought in Opus 4.8, and what effort level did it start on?**

That was Claude Code 2.1.154. In that release Claude Opus 4.8 defaulted to high effort, and the changelog pointed users to the `xhigh` level for their hardest tasks:

```
/effort xhigh
```

Two related changes shipped in the same version. The `/claude-api` skill gained support for Claude Opus 4.8 along with guidance for migrating from 4.7 to 4.8. The labels on the `/effort` slider were also renamed for clarity, so the ends that had read "Speed" and "Intelligence" became "Faster" and "Smarter".